**Changing the ip-legal practice profile by asking**

The cold-start-interview skill in Anthropic's claude-for-legal ip-legal plugin ends with a note explaining that the practice profile, the file describing a user's IP practice, can be changed through ordinary requests. The note offers two sample phrasings: "update my playbook to prefer X" and "change my approval threshold to Y." It says the user can always make such a request and that the relevant skill will write the change.